**Jurisdictional footprint and risk posture (employment-legal plugin)**

The jurisdictional footprint is a part of the practice profile in Anthropic's employment-legal plugin (anthropics/claude-for-legal). It records the states and countries where employees work, whether the company is single-state or multi-state, and any upcoming expansion, and it drives the plugin's state-specific supplement logic. Risk posture is a separate setting with three values: conservative, middle or aggressive. It governs how termination risk, restrictive covenant enforceability and leave accommodation get flagged. Both can be changed with `/employment-legal:customize`.